An empty result from a search of New York City public records is not proof that the records are absent. Any conclusion should wait until the source references, the reporting periods, the coverage and the result limits have been checked. Both cautions come from the Claude marketplace listing for the plugin Akil — New York City.